An intern at an engineering office has been told to keep a report in grays and white, but he does not know which exact shades to use or where each one belongs.

The Modern Minimalist theme in the theme-factory skill of Anthropic's anthropics/skills GitHub repository assigns a role to each of its four colors. Charcoal, `#36454f`, is the primary dark color. Slate Gray, `#708090`, is the medium gray used for accents. Light Gray, `#d3d3d3`, is meant for backgrounds and dividers. White, `#ffffff`, serves for text and clean backgrounds.

Following those roles, he would draw the line between two sections in `#d3d3d3` and color an accent in `#708090`. For a background, Modern Minimalist gives him two choices, Light Gray or White.